`autoMode.allow` loosens Claude Code's auto mode classifier, while `autoMode.soft_deny` and `autoMode.hard_deny` tighten it. Add to `allow` when the classifier repeatedly flags a routine pattern that the default exceptions don't cover:

```json
{
  "autoMode": {
    "allow": [
      "$defaults",
      "Deploying to the staging namespace is allowed: staging is isolated from production and resets nightly"
    ]
  }
}
```

Use `soft_deny` for destructive risks specific to your environment that the defaults miss, and `hard_deny` for actions to block even when the user asks. Keep `"$defaults"` in each list to retain the built-in rules.